A Rust web server for a recipe site constructs a fresh Claude client in every request handler. Its author was also following advice to "use a zero-argument client" and can't see how, since `Client::new` asks for a key.

In the Claude API Rust SDK (the `anthropic` crate, in beta), the equivalent of a zero-argument client is `Client::from_env()`. `Client::new(key)` is the constructor for code that holds an explicit API key and passes it in.

Whichever constructor is used, the recommended pattern is to build one client and clone it. The recipe server creates the client at startup and hands a clone to each part of the program that calls Claude:

```rust
use anthropic::Client;

let client = Client::from_env()?;
let for_handler = client.clone();
```